**Q: I'm new to this and just want to look up a company and its numbers. Which tools in the Quartr plugin for Claude deal with that?**

Five of the tools listed for the Quartr plugin in the Claude marketplace match that need by name. Four are company tools, and one is a financial data tool:

```
search_companies
get_company
list_companies
list_related_companies
get_financials
```

The first four concern companies: searching for them, getting one, listing them, and listing related companies. `get_financials` is the one named for financial data. Quartr's listing gives only the tool names, without parameters or descriptions, and states that its data comes from public companies across 65+ markets.